Ingrid, a QA lead, is building a server that pushes test-failure events into Claude Code. Her plan is to type an explanation at the start of every session so that Claude knows what these messages are and that no answer is needed.

That explanation belongs in the `instructions` string of her Claude Code channel, the MCP server that pushes the events. When the server connects, Claude Code hands the string to Claude as context. It should cover which events to expect, whether to reply, and, if replies are wanted, how to route them. In TypeScript it sits beside the capabilities in the `Server` options:

```ts
{
  capabilities: { experimental: { 'claude/channel': {} } },
  instructions: 'Events from the webhook channel arrive as <channel source="webhook" ...>. They are one-way: read them and act, no reply expected.',
}
```

Channels are in research preview; Team and Enterprise organizations must explicitly enable them.